Registering a program on your machine as an MCP (Model Context Protocol) server means telling Claude Code how to start it. A hosted server is added with `--transport http` and a URL, whereas a local one omits the transport flag entirely and falls back on the default, `stdio`.

```bash
claude mcp add playwright -- npx -y @playwright/mcp@latest
```

Claude Code finds the startup command by its position in the `claude mcp add` line: it is whatever follows the `--` separator.